For a warehouse planning tool, Luis is designing a traffic-light indicator that tells dispatchers whether the built-in Claude agent still has room under its usage limit. He needs to know how many states to draw and what each one means.

The Python Agent SDK answers this with `RateLimitInfo.status`. `RateLimitInfo` is the state object carried by a `RateLimitEvent`, the message sent when rate limit status changes. Its `status` field has the type `RateLimitStatus`, with exactly three values: `"allowed"`, `"allowed_warning"`, and `"rejected"`. The value `"allowed_warning"` means that the limit is approaching, and `"rejected"` means that the limit was hit.

```python
COLORS = {
    "allowed": "green",
    "allowed_warning": "yellow",
    "rejected": "red",
}


def color(info):  # info is a RateLimitInfo
    return COLORS[info.status]
```

Luis shows yellow while dispatchers near the limit and red once they have reached it.